After guessing `com.anthropic.client` and then `com.anthropic.core`, the developer of a ski-wax recommendation service still cannot get one class name to resolve. The Java service calls Claude through a cloud platform, and the code it inherited refers to `GoogleCredentials` with the import line missing.

The guesses fail because the class is not under `com.anthropic` at all. `GoogleCredentials`, used alongside the Anthropic Java SDK's cloud platform artifacts, lives in the package `com.google.auth.oauth2`:

```java
import com.google.auth.oauth2.GoogleCredentials;
```

The SDK's own classes keep their Anthropic packages: `AnthropicClient` is in `com.anthropic.client`, and `MessageCreateParams` for `client.messages()` is in `com.anthropic.models.messages`. The build also needs the artifact for the chosen platform, such as `anthropic-java-vertex` or the beta `anthropic-java-google-cloud`, declared beside `anthropic-java` at the same version.